An associate at a growth fund has four jobs due this week: find new startups worth a call, lay out who competes in one sector, write up a deal for the partners, and keep watch on rival firms. He wonders whether one assistant could help with all four.

The CB Insights plugin for Claude is described as covering that list. According to its listing in the Claude marketplace, the plugin lets Claude act as a "private markets research agent" that can source companies, build market maps, draft investment memos and monitor competitors. The listing says all four activities are powered by CB Insights' predictive intelligence.

Those four tasks line up with the associate's week in order: sourcing for the new startups, a market map for the sector, an investment memo for the partners, and competitor monitoring for the rivals. He can add the plugin with the listing's "Add to Claude" link.